**Q: How do I give Claude for Manufacturing our labor and burden rates? I use Cowork, if that matters.**

It does matter. The plugin has two routes for commercial rates, with the full rule in `shared/secret-config.md`. The first is an `MFG_*` environment variable, such as `MFG_BURDEN_RATE`, which wins when it is set. The second is a confirmed rate in the `## Plant rates` file, which onboarding step 10 writes after the plant has seen the value and said yes. Cowork users have only the second route, so your entry would look like this:

```markdown
- **Labor rate:** confirmed 71.00/hr - given by Pat Doyle, 2026-10-02
```